# Questions and answers: manifest or marketplace entry for a Claude Code plugin?

A Claude Code plugin distributed through a marketplace is described in two places: its own manifest, `.claude-plugin/plugin.json`, and its entry in the marketplace. Some fields can be set in both, and some only in the manifest.

**The UI shows a different title than the manifest sets. Why?**
For a marketplace-installed plugin, a `displayName` on the entry takes precedence over the one in `plugin.json`. Either way it is just the label shown instead of `name`. Spaces and any casing are allowed, and neither lookup nor namespacing uses it.

**Who decides whether the plugin starts enabled?**
If the user has set it in `enabledPlugins`, that setting holds. Otherwise `defaultEnabled` applies: the marketplace entry's value overrides the manifest's, and the default is `true`.

**Can a new release switch the plugin off for current users?**
Not through `defaultEnabled`. After a user's `enabledPlugins` entry is written, it persists through updates, and a changed default doesn't alter it.

**A plugin sets `"defaultEnabled": false`, yet it started enabled. Is that a bug?**
Look at what else the user installed. When a marketplace plugin is installed and starts enabled, the marketplace plugins it depends on start enabled with it, regardless of a `false` value in those plugins.

**Where do the logo and support link go?**
In `plugin.json` only. Anthropic's directory reads `icon`, `documentationUrl`, `supportUrl`, `privacyPolicyUrl`, and `termsOfServiceUrl` from it for the listing when the plugin is submitted. `icon` is a path to an image inside the plugin, such as `./logo.png`, and the other four are `https://` URLs. At load time, Claude Code ignores these fields.